**Q: Got a sample of verification instructions for CLAUDE.md that I can adapt?**

Claude Academy's AI-native SDLC playbook gives this block for CLAUDE.md, the file that holds your instructions for Claude:

```markdown
## Verifying your work

- Build: make build (must finish with "Build succeeded")
- Test: make test (all green; never skip or delete a failing test)
- Lint: make lint (zero warnings)

Run all three before reporting any task complete, and paste the output.
If a test fails, fix the code, not the test.
```

Each bullet pairs a command with its passing condition: "Build succeeded" for the build, all green for the tests, and zero warnings for lint. The last two lines make Claude run all three and paste the output before reporting completion, and direct it to change the code when a test fails.